**It worked before the key was set up, and now it doesn't**

A team connects its own encryption key, and a feature it relied on stops responding. One possible explanation is that the feature is turned off on purpose, because customer-managed encryption keys (CMEK) disable some features. To find out, check the published list of those features. Claude Enterprise has its own list and Claude Platform has a separate one, so pick the one that matches your product.